**Q: `browser_batch` says "Permission denied" after a redirect. Claude in Chrome, auto mode. Known bug?**

Yes, and Claude Code 2.1.275 (September 17, 2026) fixed it. The release changed how Claude in Chrome behaves in auto mode: for calls that auto mode's classifier has approved, it skips the Chrome extension's per-site check. Bypass mode already skipped that check, and auto mode was brought in line with it. This change fixed the "Permission denied" error that `browser_batch` returned after a redirect.

The skip in auto mode covers classifier-approved calls only. If you still see the error, run `claude --version` first to confirm that you are on 2.1.275 or newer.